There is a single chance to view the replacement credential for an MCP tunnel in Claude Enterprise, because claude.ai displays each new connect token one time only. A secrets manager is the channel for passing it from the Owner to the person running the installs. After the handover, note the expiry of the new connect token, since the tunnel client disconnects soon after that point.